The grow-pipeline skill in Anthropic's Small Business plugin treats inferred email addresses differently from verified ones. Prospects whose address was inferred are flagged, and the owner approves them as a group of their own. The skill gives its reason: bounces at volume damage the owner's sending domain for months, and that damage reaches the owner's real customer mail as well as the prospecting messages.